Reviewing settings before an upgrade, an engineer on a car dealership's lead-follow-up agent finds a `key=value` database string with an unquoted password in the middle. The upgraded self-hosted Claude Managed Agents server won't start with that, whichever release the upgrade comes from.

When another key follows `password` or `sslpassword`, the password goes in single quotes, and any quote or backslash in it is escaped with a backslash. For the password `tr\ack9`, the corrected string reads:

```text
host=db.example.com user=agents password='tr\\ack9' dbname=agents
```

Placement is restricted as well. A password may appear only after the username in a URL, in the `password` key, or in `PGPASSWORD`. The text `password=` must not sit inside another value. The engineer checks every connection string in the database settings against these rules and makes the fix in the new release's files.